**A `deniedMcpServers` list containing only `*`**

The pattern `*` matches every URL, and Claude Desktop on 3P can make it the single entry of the `deniedMcpServers` list that it supplies to Code sessions as Claude Code managed policy for MCP servers. The app does so in two situations involving the `deniedPluginMcpServers` key: its value is something other than a list, or one of its entries can't be read by the app.